`ExpiresAt` records the expiry of an MCP OAuth credential stored in a Claude Managed Agents vault. The Go SDK takes it as a Go time value wrapped in `anthropic.Time(...)`. The form does not change between operations: it is the same in `anthropic.BetaManagedAgentsMCPOAuthCreateParams`, used when the credential is created, and in `anthropic.BetaManagedAgentsMCPOAuthUpdateParams`, used when it is updated.

```go
// Creating
ExpiresAt: anthropic.Time(time.Date(2026, time.April, 15, 0, 0, 0, 0, time.UTC)),

// Updating
ExpiresAt: anthropic.Time(time.Date(2026, time.May, 15, 0, 0, 0, 0, time.UTC)),
```